**Q: What time windows can a spend cap cover? I was hoping for quarterly or yearly, since that's how our finance team plans.**

Neither is among the choices. The `period` body parameter of the Claude API's beta Set Spend Limit method (`POST /v1/organizations/spend_limits`) accepts three values: `"daily"`, `"weekly"` and `"monthly"`. The parameter is optional.

Your organization type narrows this further. In a Claude Console organization, `organization` and `workspace` limits are monthly, and setting them through the API is in an early access preview that you request from your Anthropic account team. Claude Enterprise organizations set `user` limits for individual members. Limits are keyed on scope and period together, and each period resolves independently.